**`user.custom_tool_result` and the credential behind it**

`user.custom_tool_result` can be sent by a script as well as by your application. In any Claude Managed Agents (beta) environment, a script needs just one thing to do so: a call that can use a credential the API accepts for `user.custom_tool_result`. Since an agent with async tools calls its tools from scripts, a custom tool's result should never be treated as proof of approval.